**Q: Why don't my daily plugin user counts add up to the figure I get for the whole week? I expected a simple sum.**

A person active on five days would be counted five times in a simple sum, and the endpoint avoids that. In range-rollup mode (enabled by `starting_date`) on the Claude API's beta `GET /v1/organizations/analytics/plugins`, addable counters are summed across days, but a distinct count is never summed where that could double-count.

Each field's range value is handled in one of four ways: recomputed exactly over the window, approximated with typical error under 2%, returned as null, or, for creation-event counts whose per-day values cannot overlap, summed per day, which is itself exact. Here `distinct_user_count` and `install_count` are recomputed as exact distinct counts over the window.